**Getting Claude to reply again in a muted Claude Tag thread**

To ask something new in a thread where Claude has been muted, just @-mention Claude with the request, and the mention lifts the mute. A status check doesn't have that effect: after `@Claude !status`, the thread is still muted. If you want Claude active in the thread again without making a request yet, Claude Tag has a dedicated command, `@Claude !unmute`, sent alone in that thread by someone with access to message Claude there.